The formatting reference of the 3-statement-model skill in Anthropic's anthropics/financial-services repository requires that all total and subtotal rows use bold font for their numerical values. The stated reason is to clearly distinguish aggregated figures from individual line items. The reference names specific rows for the Income Statement, Balance Sheet and Cash Flow Statement tabs, but it notes that this list is non-exhaustive. Any row in the model that represents a total, subtotal or summary calculation is to be bolded.